**Q: I've been reading through anthropics/k12-teacher-skills. Walk me through how the lesson plan skill sets up its canvas. Does Claude send all the content up front?**

It starts with the title alone. Under `rendering/claude-artifact.md` in the `k12-lesson-plan-creation` skill, Claude creates the canvas from the Design type with just the lesson title and writes the artboards (one per printed page) afterwards. If none of the lesson's documents became Design pages, Claude skips the canvas entirely. The reply to the creation step contains the canvas link and the Design type's own instructions, and from then on Claude follows those instructions for writing the canvas's data and formatting each artboard. Reading and writing that data may need a second tool, which Claude should load before deciding that it can't write to the canvas.